**Decision guide: matching a research question to a life sciences skill**

This guide covers three skills, meaning domain-specific workflows for Claude, from the Life Sciences Marketplace for Claude Code in the GitHub repository anthropics/life-sciences. Start from the question you are asking.

**"Is this idea worth pursuing, and how do I get my project moving again?"**
Choose Scientific Problem Selection (`scientific-problem-selection@life-sciences`). It rests on Fischbach & Walsh's methodology from Cell (2024) and gives a systematic framework for picking scientific problems and making strategic research decisions. It assists with ideation, risk assessment, stuck projects and strategic scientific planning. Use it to pitch and refine a new idea, to weigh a project's risks and feasibility, to work through decision trees in an active project, or to plan strategy and choose a problem.

**"How likely is this trial to meet its goal?"**
Choose Clinical Trial Forecast (`clinical-trial-forecast@life-sciences`), provided that the trial is a registered one. You receive a probability estimate, a cited report and the simulation model underlying the number. This skill runs in Claude Science.

**"Do my designed protein binders hold up?"**
Choose Binder Gauntlet (`binder-gauntlet@life-sciences`) if the binders are de novo designs. Validation relies on independent re-prediction and on controls. The skill then profiles developability and writes a dossier, and that dossier states what was left unchecked. The marketplace attaches a warning to this skill: "All results are computational predictions."